**I'm SSH'd into a box with no browser, and a Claude Managed Agents session seems to be taking a while. Any way to see its activity as it happens?**

Use the `ant` CLI to stream the session's events straight into your shell:

```sh
ant beta:sessions:events stream --session-id "$SID" --format yaml
```

Set `SID` to the session's ID beforehand. Note the resource name: live events come from `beta:sessions:events`, while `beta:sessions` is for operations on the session object. If you don't have the ID at hand, list your sessions first:

```sh
ant beta:sessions list --transform '{id,title,status,created_at}' --format jsonl
```

Watch for `session.error` events in the stream, since Managed Agents reports errors as events and not as a session status value.